**`base64.standard_b64encode` for Claude image input**

`base64.standard_b64encode` turns raw image bytes into the base64 form that a Claude Messages API `base64` source carries. In Python, `httpx2.get(image_url).content` supplies the bytes, and `.decode("utf-8")` converts the encoded result to a string. That string becomes `data`, and `media_type` travels beside it in the image block:

```python
import base64
import httpx2

image_url = "https://platform.claude.com/docs/images/vision-example.jpg"
image_data = base64.standard_b64encode(httpx2.get(image_url).content).decode("utf-8")

image_block = {
    "type": "image",
    "source": {"type": "base64", "media_type": "image/jpeg", "data": image_data},
}
```